Execute, report back, continue: an application on the Claude API follows that sequence whenever Claude requests one of its user-defined tools. If Claude supplies `{"location": "Paris"}` for a weather tool, the application runs the lookup using that input, sends the output in a `tool_result` message, and carries on with the conversation. What sets the sequence in motion is a `tool_use` block in Claude's response.